An automation engineer wants an alert whenever someone edits Claude's settings in her company's Slack. She has spotted a last-changed timestamp and hopes it can drive the alert directly.

The timestamp is `updated_at`, a read-only attribute of the `anthropic_beta_claude_tag_slack_workspace` resource in the Anthropic Terraform provider. It records when Claude Tag's record of the workspace last changed. It moves on every change to a setting, but it can also move when something that no response holds changes. A later value therefore means the workspace should be read again, not that a setting changed.

The attribute has a blind spot as well: attaching or detaching a Bundle does not by itself move it. Her script should treat a newer `updated_at` as a cue to reread the workspace and compare the settings before raising any alert.